A `namespaceSelector` replaces the `ipBlock` in the egress part of the `claude-runner-egress` NetworkPolicy when Claude Code's self-hosted Agent Proxy (public beta) runs as a pod in the same Kubernetes cluster as the runners. It matches the proxy's namespace, for example `agent-proxy`:

```yaml
  egress:
    - to:
        - namespaceSelector:
            matchLabels:
              kubernetes.io/metadata.name: agent-proxy
      ports:
        - port: 8443
          protocol: TCP
```

Change `port` to whichever port the proxy pod listens on. The cluster IP of the proxy's Service has one place only, the runner's hosts entry, and stays out of the policy.